An engineer at a small investment newsletter has been asked to evaluate a tool for looking up market information. His manager has two questions: whether it handles financial topics or only general web lookups, and whether it explains how to connect, authenticate and pay.

The You.com Agent Skills plugin in the Claude marketplace on claude.com addresses both. Its listing describes skills in five areas: search, contents, research, finance, and integration discovery. Finance has its own place among them, which answers the first question. For the second, the listing says the plugin includes guidance on MCP, ARD, API-key, OAuth, and MPP/x402 payments. The engineer can report that signing in with an API key or through OAuth is covered by that guidance, along with MPP/x402 payments, and then read the plugin's source through the link on its listing page for the details.